**Q: I assumed the Cookbook's Deepgram notebook just hands Deepgram the audio link. So why am I seeing "Failed to download audio file"?**

The Claude Cookbook's Deepgram notebook (Python, published April 10, 2024) does not pass the link along. It downloads the audio itself with `requests` and gives Deepgram the bytes:

```python
response = requests.get(AUDIO_FILE_URL, timeout=60)
if response.status_code == 200:
    buffer_data = response.content
else:
    print("Failed to download audio file")
    return

payload: FileSource = {
    "buffer": buffer_data,
}
```

This code sits inside the notebook's `main()` function. The message you saw means the request to `AUDIO_FILE_URL` returned a status code other than 200, so the function returned before any transcription was requested. Check the address in `AUDIO_FILE_URL`. On a 200 response, the bytes go into a `FileSource` payload under the `"buffer"` key.